**Case Walkthrough: From Uploaded Files to Finished Documents in Claude Chat**

Marcus has a contract in .docx format and a set of meeting notes. He wants suggested edits on the first and a slide deck from the second. His Claude account has Code execution and file creation enabled, which Skills need in order to run.

He begins by uploading the contract and asking for redlines. Claude can work with uploaded .xlsx, .pptx, .docx, and .pdf files inside a contained environment, where it creates slides, performs analyses, and adds suggested edits. This capability needs access to external data sources, so Marcus turns on "Allow limited network access" when the prompt appears. Because he uploaded the file in Chat, his original stays as it was, and Claude produces a new version that he can download or open in Drive.

Next he writes: "Turn this meeting notes document into a PowerPoint presentation." Marcus never names a Skill, which is a folder of instructions, scripts, and resources for a specialized task. Claude picks the relevant one from the request, and Marcus sees it mentioned in Claude's chain of thought. PowerPoint creation is covered by the Anthropic Skills, the built-in set that Anthropic creates, tests, and maintains, which also covers Excel, Word, and PDF files.

The result is a downloadable file that Marcus can save to his computer or directly to Google Drive. There is one exception. If Claude Slides and Claude Docs were turned on for him, asking for a deck or a document could create an artifact instead. He would keep working on that artifact with Claude and export it when done.